**One question in depth: can the Compliance API tell whether a local session has ended?**

A dashboard developer at a Claude Enterprise organization wants an "open or closed" column for Claude Code sessions running on users' machines. The local session endpoints offer no such value. A local session has no lifecycle status on the server, so the object contains no `status` field.

What Anthropic holds is a series of inference calls, the Claude API requests that the client sent under one client session ID. When the user starts another conversation or clears the context, later calls go to a new session record. The earlier record stays visible for as long as retention allows. Retention is applied call by call: the oldest calls drop away first, and the session stops being returned when its final call has aged out.

The closest useful column is "last activity," taken from `updated_at`, the UTC time of the session's last call. Its precision depends on where it is read. In list results it is a lower bound, and it can lag for a moment when a session is still active at a page boundary or at the upper end of a `created_at` window. A direct retrieval always reflects the exact latest retained call:

```bash
curl --fail-with-body -sS \
  "https://api.anthropic.com/v1/compliance/apps/sessions/local/clls_01HyLqMnOpQrStUvWxYzAbCd" \
  -H "x-api-key: $ANTHROPIC_COMPLIANCE_ACCESS_KEY" \
  -H "anthropic-version: 2026-10-21"
```

This request returns the bare session object, the same one the list contains, without an envelope or transcript content. A malformed ID produces 400 Bad Request. The messages endpoint is equally exact. For a dashboard fed by `updated_at.gte` polling, periodically reconciling an older window is therefore more thorough than stretching the overlap between polls.